The figure of $20 per month is the US price of the Claude Pro plan, Anthropic's paid Claude chat plan for individuals. Subscribers elsewhere may see a different monthly amount, shown in their local currency where that is supported. The total at checkout can also exceed the displayed price, because some regions add tax at that step whereas others build applicable taxes into the listed price.